A request to Claude for a deck or a document can end in one of two forms. For a user who has Claude Slides and Claude Docs turned on, it may become an artifact, something they continue to work on with Claude and export at the end. Otherwise the result is a file to download to the computer or save straight to Google Drive, which is the output Claude delivers when it uses a Skill for document creation.